**Q: Once I collect the exit tickets from a math lesson made with Anthropic's `k12-lesson-plan-creation` skill, how am I supposed to sort them?**

The plan gives you three buckets: *Got it*, *Almost there* and *Needs re-teaching*. Each bucket comes with explicit criteria describing what a response in it contains. The skill's own example is "Got it: correct equation with the unknown where it lives in the story", in place of the bare label. All three criteria must appear in the lesson plan and are never truncated to labels. In `lesson.json`, the file that describes the lesson's content, the sort criteria are a `cards` block placed in the lesson plan after the exit ticket has been pulled in.